**What gem do I need for Claude Managed Agents in Ruby? Is there a separate agents package?**

You use the regular Anthropic Ruby SDK, which is published as the `anthropic` gem. Install it from the command line:

```bash
gem install anthropic
```

Then load it at the top of your Ruby file and build a client:

```ruby
require "anthropic"

client = Anthropic::Client.new
```

The Managed Agents calls are reached through that client under the `beta` namespace. For example, `client.beta.agents.create` creates an agent, `client.beta.environments.create` creates an environment, and `client.beta.sessions.create` starts a session. The name you install and the name you require are the same word, `anthropic`, in lowercase.